A person weighing supplier bids is given three things in the short chat reply: the provisional recommendation with its main tradeoff, the requirements that remain open before an award, and the next-step question. They fill the headline, exceptions and decision-waiting positions of the standard report summary. This is how `shared/replies.md` in the Claude for Manufacturing plugin adapts that summary to the supplier bid comparison.